The renewal-tracker skill (commercial-legal plugin, Anthropic's claude-for-legal repository) has Claude prepare a one-page brief when a non-lawyer wants to act on a renewal without having consulted an attorney. It covers the counterparty, current term end and cancel-by date, renewal price mechanism, what happens if nothing is done, alternative vendors, and three things to ask the attorney before the window closes. For a referral, the user is pointed to their professional regulator: the state bar in the US, the SRA or Bar Standards Board in England & Wales, or the Law Society in Scotland, Northern Ireland, Ireland, Canada or Australia.